**Same request, different result on two Claude API accounts**

Suppose code edits an earlier message, the system prompt or the `tools` array, then resends a thinking block that Claude Sonnet 5.5 generated before the edit. A newer Claude API account gets a 400 error, while an older one without any opt-in doesn't have the check enforced. The dividing line is the account creation date of August 31, 2026. From that day onward, new accounts have thinking blocks checked against their conversation prefix by default. This is prefix-binding enforcement, which older accounts can turn on through the `thinking-binding-controls-2026-08-01` beta.